# Lookup table: what each request body does to a Claude Platform user profile

`POST /v1/user_profiles/{id}` updates the user profile that represents one end customer, and only the fields in the request change. To call it, you need the `uprof_` ID that you stored at creation and credentials for the organization that created the profile. Use the credentials you created it with.

| You send | Result |
|---|---|
| `name` | Replaces the stored name |
| `access_type` | Replaces the stored value |
| A field inside `external_user_details` | Replaces that field |
| `null` for an `external_user_details` field | `400`; these values can't be cleared |
| A `metadata` key with a value | Overwrites that key |
| A `metadata` key with `""` | Deletes that key |
| `metadata` that omits a stored key | That key stays as it is |
| `enforcement_status` or `enforcement_actions` | `400`; Anthropic sets these, and a create request containing either fails the same way |

The last row catches developers who want to suspend a customer themselves. Your own decision about an account goes in `external_user_details.account_status`, a field separate from the `enforcement_status` that Anthropic controls. This Python SDK call combines the third and sixth rows, with `profile_id` holding the stored ID:

```python
client = anthropic.Anthropic()

profile = client.user_profiles.update(
    profile_id,
    external_user_details={"account_status": "suspended"},
    metadata={"trial_cohort": ""},
)

print(profile)
```

Afterward the account is marked suspended and the `trial_cohort` key is gone. The `name`, the `access_type` and every other metadata key keep their earlier values.